**Which graphics a Claude Code mod can draw on each surface**

The surface determines which graphic elements a mod has. In the terminal, a grid of colored cells is a `Raster` and a picture is an `Image`. In VS Code, the graphic element on offer is `Svg`, an SVG document. The Desktop app supports `Svg`, adds `Shader` for a GPU-drawn backdrop over an `Svg`, and shows `Image` when the Code tab runs Claude Code v2.1.337 or later. Apps other than the terminal have no `Raster`, so a hook checks `e.surface` and draws text there.